For Estonia-specific accounting in the Arfiti ERP, the Claude plugin marketplace on claude.com lists a country pack. It deals with that country's monthly VAT return, with payroll and the TSD declaration, and with the annual report for the e-Business Register. The plugin that serves as this Estonia country pack is named Arfiti Estonia.